The budget sheet for a film-subtitle localization service assumes 50 million input tokens and 5 million output tokens a month on Claude Opus 5.5. Its owner asks what the same volume would cost on Claude Fable 5.2.

Input and output rates both double. Claude Opus 5.5 charges $4 USD per million input tokens and $20 USD per million output tokens, which totals $300. Claude Fable 5.2 charges $8 and $40, which totals $600.

Fast mode (`speed: "fast"`) on the Claude API keeps the same ratio. Claude Opus 5.5 costs $8 and $40 there, or $600 for this volume. Claude Fable 5.2 costs $16 and $80, or $1,200.

One line of the sheet stays put. Prompt cache reads are $0.20 USD per million tokens on both Claude Fable 5.2 and Claude Opus 5.5. That figure shouldn't be copied to other models, since cache read prices differ by model.